**Which organization's rules decide Claude Tag access in a Grid workspace**

To work out who may use Claude in a particular Slack workspace within an Enterprise Grid, an admin checks which Claude organization that workspace is paired with. That organization's access settings are the ones in force there. Channels shared across workspaces that are paired to different organizations need separate consideration. For everything confined to one workspace, the pairing is what determines Claude Tag access on a Slack Enterprise Grid.